# Design note: keys, secrets and outside parties in the self-hosted Agent Proxy

The self-hosted Agent Proxy for Claude Code takes its configuration from environment variables when it starts. This note groups the settings that decide which key material it holds and what other parties receive.

**Files the proxy needs.** The interception certificate authority (CA) is a PEM file named by `SELF_HOSTED_AGENT_PROXY_CA_FILE`, a required setting with no default path. The Agent Proxy key is found through `SELF_HOSTED_AGENT_PROXY_KEY_FILE`, for which the `run` command (`claude self-hosted-agent-proxy run`) supplies `/etc/agent-proxy/agent-proxy-key`. The key belongs in a file that only the proxy's account can read.

**Two origins of secrets.** One is the secrets file, whose path goes in `SELF_HOSTED_AGENT_PROXY_SECRETS_FILE` and is unset by default. The other is Anthropic, which sends secrets and tokens from credentials saved in the organization's settings on claude.ai. The proxy takes those unless `SELF_HOSTED_AGENT_PROXY_ACCEPT_INLINE_SECRETS` is changed from `true` to `false`.

**Other organizations.** Programs in sessions can use API keys from other Anthropic organizations whose IDs appear, separated by commas, in `SELF_HOSTED_AGENT_PROXY_EXTRA_ALLOWED_ORG_IDS`. Nothing is listed by default. A listed organization can receive data from any session behind the proxy, so the list should contain only organizations under your own control.

**Anthropic's checks.** For headers named in `SELF_HOSTED_AGENT_PROXY_REDACT_HEADERS` and query parameters named in `SELF_HOSTED_AGENT_PROXY_REDACT_QUERY_KEYS`, the checks get `redacted-by-agent-proxy` as the value, with the query parameter case handled on a best-effort basis. Review blocking rules first, because a rule that blocks requests by comparing a now-redacted value stops matching.